Claude Tag read-only mode and `terraform apply` both work against hand-made changes to Claude Tag settings, but at different moments. Read-only mode acts first and stops most manual edits before they are made. Terraform, using the `anthropic_beta_claude_tag_*` resources in Anthropic's provider, acts later: an edit made outside Terraform goes through, and the next apply undoes most such changes. Each one covers most edits, not all of them. The provider's resources call the Claude Tag API, which is in beta and open only to Claude Enterprise organizations.